**Require approval for each search**

**Require approval for each search** is a web search setting in Claude for Government, and it is on by default. Under the default, a Claude Desktop user approves each query before it is sent. Claude transforms the query into a generic, de-identified search request and shows the user the exact text of that request. Web search itself has to be enabled by an administrator first, through the **Web search** card on the Config page.